**I thought streaming meant tokens always trickle in. Why does my weather tool feel instant while my report-writing tool goes quiet for minutes?**

Both tools are subject to the same default. The Claude API buffers and validates each tool-input parameter before it emits any `input_json_delta` event (the stream event that carries fragments of tool input) for that parameter.

With something as small as `{"location": "Paris"}`, you can't see the wait. When the parameter is a document, a code block, or a file body, nothing arrives until Claude has generated all of it. A 20K-token parameter produces a silent gap of several minutes on the stream. Setting `eager_input_streaming: true` on the tool turns the buffering off, provided your client can handle invalid JSON.